A build engineer named Kwame runs a script that asks Claude Code hundreds of throwaway questions every night. Nobody will ever reopen those conversations, so he wrote a cleanup job that deletes their transcripts afterward.

The `--no-session-persistence` flag avoids writing the transcript in the first place. It works in print mode only, the non-interactive mode started with `-p`:

```bash
claude -p --no-session-persistence "query"
```

With the flag, Claude Code skips writing the session's transcript to disk. The direct consequence is that the session can't be resumed, so Kwame should keep the flag off any run that he might want to continue later.

One caveat affects his cleanup plans. The flag covers the transcript, and some session files are still saved to disk even when it is set.